Months ago, a newsroom's systems editor permitted a government statistics site so that Claude could read its pages for reporters. Now she notices that a script Claude ran on an attached spreadsheet downloaded a file from the same site, though she never approved it for code.

One list governs both in Chat in Claude Desktop on third-party (3P). Web fetch, the tool that retrieves pages, uses `allowedEgressHosts`. So does the advanced file analysis sandbox, the isolated local VM where Claude runs code. In Claude Desktop 2.42304.0 or later, a host listed for web fetch is therefore open to sandbox commands too, unless its entry opens the host to web fetch alone.

The editor can change the site's entry to that web-fetch-only kind. Otherwise sandbox commands, which run without an approval prompt by default, can upload readable data to the site and run what they download.